The brand-guidelines skill in Anthropic's anthropics/skills repository lists four main brand colors for Anthropic, each with a hex code and a role. Dark is `#141413` and serves for primary text and dark backgrounds. Light is `#faf9f5`, used for light backgrounds and for text placed on dark. Mid Gray, `#b0aea5`, is for secondary elements. Light Gray, `#e8e6dc`, is for subtle backgrounds.